**Q: Pushed a new `autoModeRules` value to Claude Desktop on 3P and Auto mode vanished. I expected a bad rule to be skipped. What happened?**

Claude Desktop probably can't read the value. `autoModeRules` is the key that gives the Auto mode safety classifier your organization's trusted context and its block and allow rules. When Claude Desktop can't read it, Auto mode is turned off until you correct the value.

Two examples of an unreadable value are one with a misspelled member and one with more than 16,384 characters of JSON. Check the spelling of members such as `environment`, `allow` and `hard_deny`, and measure the length of the JSON. Then deploy the corrected value.